It is Wednesday, the outage for a car-rental damage-report agent is set for Saturday, and the engineer wants to finish whatever can be done early on the Kubernetes side.

Self-hosted Claude Managed Agents lets the new release be prepared ahead of the maintenance window:

1. Extract the new release's `.tar.gz` archive.
2. Build images from that archive, tag them with its release number, and push them.
3. Copy the server values file, `cma-server-values.yaml`, and each sandbox values file, such as `cma-values.yaml`, into the top directory of the new archive.

Pushing new images is no reason to delete the previous sandbox image. Some existing sessions go on using it, so it stays in the registry. The copied values files then need edits of their own, including a top-level `release: 0.20.0` in every one.